`POST /v1/user_profiles` on the Claude API registers an end customer and responds with an ID that starts with `uprof_`. The call is not idempotent, so it should run once per customer, with the returned ID saved on your own customer record. In the Python SDK:

```python
profile = client.user_profiles.create(
    name="Example Corp",
    external_user_details={"reference_id": "cust-123"},
)
print(profile.id)  # uprof_ ID: save it on the customer record
```